Noor is designing a database table to hold flagged Claude API messages for her team's review queue. Before writing the schema, she wants the top-level fields and which ones may be empty.

Get Review Item, the beta Compliance API endpoint `GET /v1/compliance/review/items/{item_id}`, returns a `BetaComplianceReviewItem` object:

- `type`: always `compliance_review_item`
- `actor`: who a message is attributed to, or null
- `content_expires_at`: the deadline for reading and saving a copy
- `created_at`: for a message, when Anthropic received the call
- `details`: what is particular to this kind of item
- `item_id`: for a message, its own ID (`msg_...`)
- `organization_id`: a UUID; for a message, the organization that sent it
- `read_reason`: why the item is readable
- `user_profile_id`: `uprof_...`, null when none was recorded
- `workspace_id`: `wrkspc_...`, null when not attributed to a workspace

Noor makes the columns for `actor`, `user_profile_id` and `workspace_id` nullable.